**Two model IDs change, and timing matters**

Moving an advised application to Claude Fable 5.2 touches the executor's ID and the advising model's ID, the second taking `claude-fable-5-2` or `claude-mythos-5-2`. Agents in Claude Managed Agents that have an advisor need both updates too. In Messages API code, apply the second update when a conversation starts. Applied midway, it alters `tools`, and resending older thinking blocks then yields a 400 from the prefix check, unless `thinking.block_binding.prefix_mismatch_behavior` is set to `"drop_block"` (with the `thinking-binding-controls-2026-08-01` beta header). The field in question is `model` in the beta advisor tool's definition.